Screenshot results for the Claude API computer use tool are encoded as base64 PNG or JPEG and returned as image content in a `tool_result`. A PNG image block in Python looks like this, where `png_base64` is the application's encoded capture:

```python
{
    "type": "image",
    "source": {
        "type": "base64",
        "media_type": "image/png",
        "data": png_base64,
    },
}
```

Relevant metadata, for example a timestamp or the display state, should be included as well. When screenshots are large, compressing them is worth considering as a way to improve performance.